**I figured Managed Agents prompt caching is offered on every cloud where Messages API caching is. Am I wrong?**

Yes, its platform list is shorter. Prompt caching (reusing a processed prompt prefix to save time and cost) is in Beta for Managed Agents. It covers all models and is listed for three platforms: the Claude API, Claude Platform on AWS, and Claude Models on Google Cloud (Anthropic managed).

Four other platforms list the Messages API as the only API for prompt caching: Amazon Bedrock, Amazon Bedrock (bedrock-runtime), Claude Models on Google Cloud (Google managed), and Microsoft Foundry. On those, you opt in by adding `cache_control` to a Messages API request. Similar names are easy to confuse: Claude Platform on AWS is on the Managed Agents list and Amazon Bedrock is not, and the two Google Cloud options split the same way.